Twelve read-only skills for working on Pinterest Ads are bundled in a single plugin in the Claude marketplace on claude.com. An advertiser could turn to them for testing, budget pacing, attribution, Performance+, Shopping, keywords, creative or campaign audits, which are the topics the marketplace entry names. The plugin that carries this set of 12 is called Pinterest Ads Optimizer - Automations.app, and its page has an "Add to Claude" link.